# Worked example: capturing full API bodies per user in the Python Claude Agent SDK

A developer wants to inspect the exact Messages API traffic behind one user's agent runs. The Claude Agent SDK can export it through OpenTelemetry with `OTEL_LOG_RAW_API_BODIES`, which emits request and response JSON as the log events `claude_code.api_request_body` and `claude_code.api_response_body`.

**Weighing the exposure.** A body can hold the entire conversation history, although extended-thinking content is redacted. Turning the variable on implies consent to everything that `OTEL_LOG_USER_PROMPTS`, `OTEL_LOG_TOOL_DETAILS`, and `OTEL_LOG_TOOL_CONTENT` would reveal. It should stay unset unless the observability pipeline is approved to store the data the agent handles.

**Picking a mode.** A value of `1` places bodies inline, truncated at 60 KB by default. The conversations here are long, so the developer uses the `file:<dir>` form. It saves untruncated bodies on disk and puts a `body_ref` path in each event.

**Tagging the user.** The same options attach the requesting user and tenant to every span and event of the request. `request` is the web framework's incoming request object, and `quote` percent-encodes the IDs.

```python
from urllib.parse import quote

options = ClaudeAgentOptions(
    env={
        # ... exporter configuration ...
        "OTEL_RESOURCE_ATTRIBUTES": f"enduser.id={quote(request.user_id)},tenant.id={quote(request.tenant_id)}",
        "OTEL_LOG_RAW_API_BODIES": "file:/tmp/api-bodies",
    },
)
```

**Reading the results.** The developer filters on `enduser.id` and follows `body_ref` to each file. With tracing (beta) also enabled, one span for an aborted request shows no token counts. That is expected behavior: spans record token counts when the API request returns usage data, and failed or aborted requests may omit them.